Consulting Google Search Console in natural language from Claude is one of the functions of a plugin aimed at agencies and community managers. The tools associated with it carry the prefix `gsc_` and are named `gsc_top_queries`, `gsc_search_analytics`, `gsc_list_sites` and `gsc_keyword_positions`. All four appear in the Claude marketplace listing for Abency, the plugin that manages an agency's brands through one connection.